Stored and served are separate states for a plugin version in a Claude Enterprise organization. A Plugins API upload can succeed on an unpinned plugin and, rarely, still not reach members, which can happen while a version saved in claude.ai awaits its content scan. You can then choose the new version yourself, at the cost of pinning the plugin so that later uploads are no longer served automatically. Both the diagnosis and the fix use one field, `served_version_id`: compare it with the uploaded version's `id`, and set it if they differ.